**Why `sub` is the wrong key for an agent**

An administrator may be tempted to match agents on the JWT's `sub` claim, but that value can change, so an authorization server must not rely on it. A claim common to several agents is unsuitable too. When a self-hosted Claude Managed Agents deployment presents a workload authorization grant for an access token, the server checks it against the agents the operator listed for it, using two claims in combination: `iss` and `agent_id`.